A platform engineer at an animation studio writes cleanup automation for a Linux render server. Session folders there are plain copied directories with no Git repository, and she worries that an artist will delete a session and lose a day's edits.

The risk is real in Claude Desktop SSH remote sessions. From version 19.28495.1, deleting a session that works in a folder created by the host's `WorktreeCreate` hook also runs the host's `WorktreeRemove` hook, which can delete that folder. Claude Desktop skips the hook when the folder is a Git worktree with uncommitted changes, but that check can't help a folder outside Git.

When the folder isn't under Git, only the `WorktreeRemove` hook itself can protect unsaved work. She should write the hook so that it looks for unsaved work and stops with an error when it finds any.